# Briefing: What the Zoom Plugin's PKCE Example Holds and Where It Sends You

**The plugin.** The `anthropics/knowledge-work-plugins` repository on GitHub includes a Zoom plugin for Claude in the directory `partner-built/zoom-plugin`. According to its README, the plugin helps choose the right Zoom surface, shape implementations, debug failures and route into the right Zoom references, without making the user read the whole doc tree first. It is installed as a local Claude plugin, with its manifest at `.claude-plugin/plugin.json`.

**The example file.** Within the plugin, the oauth skill has an example named `pkce-implementation.md`, devoted to the OAuth technique called PKCE. Despite its title, the file is a signpost and supplies no code of its own. Its opening instruction reads:

> See [../concepts/oauth-flows.md] and official Zoom samples for implementation details.

**Destination inside the plugin.** The first reference, `concepts/oauth-flows.md`, belongs to the oauth skill itself.

**Destinations outside the plugin.** The second reference is to Zoom's official sample repositories on GitHub, and the skill names four of them. Two carry "server-to-server" in their names: `zoom/server-to-server-oauth-token` and `zoom/server-to-server-oauth-starter-api`. The remaining pair are `zoom/oauth-sample-app` and `zoom/user-level-oauth-starter`. All four sit under `https://github.com/zoom/`.

**Practical consequence.** A developer who opens the PKCE example hoping to copy an implementation will find nothing there to copy. The details have to come from the oauth skill's file on OAuth flows or from those four Zoom repositories.